**Q: I thought an MCP working group could only come out of an interest group. I already know exactly what I want to build. Do I really have to run an interest group first?**

No. In the Model Context Protocol (MCP) project, earlier discussion in an interest group helps when you form a working group, but it is not required. With a clear deliverable, you may propose the working group directly. Your impression probably comes from the usual path, in which an interest group frames a problem and a working group then solves it. Skipping that stage does not remove the other steps. The problem should be widely acknowledged and need coordinated work, the group and its Leads need sponsorship, and the proposers submit a charter once they are sponsored.